**Do I have to write the cursor loop myself when using an SDK?**

*I want every agent in my org. We have a Python service today and a Go one coming.*

No. Every Anthropic SDK ships an auto-paginating iterator for Claude Managed Agents (beta) lists, which follows the `next_page` cursor for you. How you reach it depends on the language. Python and TypeScript let you iterate the list result directly:

```python
for agent in client.beta.agents.list():
    print(agent)
```

The other SDKs, Go included, expose the iterator through a separate method. Iterating the plain result of Go's `client.Beta.Agents.List` returns a single page, so a line-by-line port of the Python loop would miss everything after it. In any SDK, the iterator moves forward only.